An issuer, a service account and a rule make up the Anthropic half of linking Google Cloud compute to the Claude API through Workload Identity Federation. The federation issuer registers Google, and the federation rule says which Google identity tokens match and which Anthropic service account they target. You can create all three by sending their values to the Admin API, or let the Claude Console build them from identical values: open `platform.claude.com/keys/workload-identity`, click **Connect workload**, and pick the **Google Cloud** tile.